Deferring a task, marking it complete or undoing that completion is handled by `defer_task`, `complete_task` and `uncomplete_task`, and `update_task` and `delete_task` edit or remove it. For an event already on the calendar, Claude has `move_event`, `update_event` and `delete_event`. These eight tools for changing existing items are provided by BusyCal, a plugin in the Claude marketplace that works through the BusyCal app on a Mac.